**I signed in to Claude Code with my claude.ai account and now I see plugins ending in `@synced` that I never installed in the terminal. Where did they come from?**

Those are the plugins enabled for your claude.ai account. In terminal sessions where you sign in with that account, Claude Code downloads them into `~/.claude/plugins/synced/` and loads each one under the name `<name>@synced`.

The setting behind this is `syncClaudeAiPlugins`, a Boolean that requires Claude Code v2.1.273 or later. It is unset by default, and unset means that your account's plugins sync, so no action on your part was needed for them to appear. Writing `true` changes nothing, because it is the same as leaving the key unset. Only `false` turns the download off.